Someone browsing an Enterprise Frontier Safeguards (EFS) bucket in Amazon S3 can tell content apart by folder. Cases, responses, summaries and notices sit in `review-cases/`, `review-responses/`, `review-summaries/` and `review-notices/`, and transcripts sit in `transcripts/`. Retained data follows identical grants and rules at the top level and beneath `safeguards-data/`. A small object that appears briefly in `verify/`, `safeguards-data/verify/` or `transcripts/test-setup/` belongs to a check, as can some intentionally refused role attempts. These come from "Test setup" and the checks that follow it.